Guided Access on an iPhone or iPad can fail by refusing to start or by refusing to end. Failures to start are tied to being outside an app, to the Accessibility Shortcut, and to iOS 26 reports of "Guided Access Unavailable". The Tinyphone plugin in the Claude marketplace addresses these problems in a skill called `tinyphone-guided-access`, according to its listing.